A solo knowledge-management lawyer has a folder of bar association guidance she saved some time ago. Asked to propose an AI usage policy, she suspects the folder is out of date and doesn't know what else to check.

The policy-starter skill in Anthropic's claude-for-legal repository (ai-governance-legal plugin) includes a research step for this. After a scope interview establishes the deployment context, meaning the setting where the policy will apply, the skill tells Claude to web search for current published model policies and guidance relevant to that context. The list it names is the ABA, state bars, ILTA, CLOC, NIST, peer-firm or peer-company policies, current state AI laws, the EU AI Act, and sector regulators as applicable.

The selected policy sections are drafted from what that search finds. She starts the process with `/ai-governance-legal:policy-starter`.